`account_id` is a grouping field in the usage report of the legacy Usage and Cost API, a report that includes Claude Managed Agents (beta) session usage. For session usage, the field holds the ID of the member who started the session. It covers two cases: sessions started in the Claude Console, and sessions started with a personal key that is scoped to a single workspace.